**Q: I've been planning to hand-write JSON Schema for what my Rust MCP tools return. Is that really necessary with `rmcp`?**

No. With `rmcp`, the Model Context Protocol SDK for Rust, you derive `JsonSchema` on your output types, and the server can then advertise their shape as the tool's output schema. The `///` doc comments on fields become property descriptions in that schema.

```rust
#[derive(Debug, Serialize, JsonSchema)]
pub struct Forecast {
    /// Latitude the forecast is for.
    latitude: f32,
    /// Longitude the forecast is for.
    longitude: f32,
    /// The forecast periods, soonest first.
    periods: Vec<Period>,
}
```

Here the `latitude` property is described as "Latitude the forecast is for." The weather server example imports the derive through `rmcp::schemars::{self, JsonSchema}`, and `Period` is a second struct with the same derives.